**Task fields available through `opt_fields` in Asana**

`opt_fields` is the Asana REST API parameter that expands a compact record. The asana-api skill's reference, in the asana plugin of anthropics/claude-tag-plugins, names these as the key task fields to request with it:

```
name, notes, html_notes, completed, completed_at, assignee,
assignee_status, due_on, due_at, start_on, projects, memberships,
parent, num_subtasks, tags, custom_fields, dependencies, dependents,
followers, permalink_url, created_at, modified_at
```

Among them, `memberships` gives the project plus the section of a task.